`claude-opus-4-5-20251101` and `claude-opus-4-5` both refer to the deprecated Claude Opus 4.5, and each string serves more than one platform.

The dated form is the model ID on the Claude API and on Claude Models on Google Cloud (Anthropic managed):

```
claude-opus-4-5-20251101
```

The undated form is the alias on the Claude API. On Microsoft Foundry and on Claude Platform on AWS, the same string is the model ID:

```
claude-opus-4-5
```